The `zoom-meeting-sdk-windows` skill belongs to the partner-built Zoom plugin in Anthropic's knowledge-work-plugins repository on GitHub. It covers the native C++ SDK for embedding Zoom meetings in Windows desktop applications, and all of its documents are based on Zoom Windows Meeting SDK v6.7.2.26830. The skill cautions that a different SDK version may differ in three ways: which callback methods are required, which error codes it uses, and how the API behaves.